# Case study: two tickets from a resumable research tool

A research tool on the Claude API lets users pause a conversation and return later. It caches prompts and uses cache diagnostics, sending the last response's `id` as `diagnostics.previous_message_id` so that the API can compare the new request with a stored fingerprint of the old one. Two tickets arrived, each with a non-null `cache_miss_reason`.

**Ticket A: `previous_message_not_found` after resuming.** The reporter assumed that the resume code had corrupted the prompt. The type does not support that conclusion, because it states only that the API holds no fingerprint for the supplied id. The team went through the three typical causes. The earlier request had included `diagnostics`, and both requests had run in the same workspace. What remained was elapsed time: the pause had been long enough for the fingerprint to expire. For useful comparisons, the team kept opting in on every turn and ran its checks on turns sent close together.

**Ticket B: `messages_changed` during a live session.** This type carries much more information. It is reported when the model, system prompt and tools all match the previous request, yet an earlier entry in `messages` was altered, reordered or removed where the list should only have been extended. The tool had a "delete this question" button that dropped a turn from the middle of the history.

**The triage rule that followed.** The two tickets belong to different classes. Any `*_changed` type identifies the first point of divergence between the requests, so it goes to the owner of that part of the prompt. `previous_message_not_found` and `unavailable` signal that no comparison was produced, so neither locates a divergence.